**Q: I need Claude to click around in things. Some tasks are on websites, others in a desktop app. Which tool do I want, and how does it reach my machine?**

Claude Platform has a tool for each case. For websites, the browser use tool lets Claude navigate, read and interact with webpages in your own browser environment. For the desktop app, the computer use tool gives Claude screenshot, mouse and keyboard control of a desktop environment.

To wire them up, look at the browser and computer use SDK toolsets. These are classes in the Python and TypeScript SDKs that connect either tool to a browser or a desktop. You supply that browser or desktop yourself, and the toolset class links it to the tool.